A developer who wants to watch Claude Sonnet 5.5 reason about which of several tools to call, and in what sequence, can start from a ready-made Python example. It supplies a mock `weather` tool and a mock `news` tool together in a single `tools` list, sends the request to `claude-sonnet-5-5` through the Claude API with adaptive thinking turned on, and displays the model's summarized thinking next to its tool calls. This is the multiple-tool-calls example in the Claude Cookbook notebook titled "Extended thinking with tool use".